Anyone checking today's requirements for Model Context Protocol (MCP) extensions should rely on the current specification and its changelog, because a finalized proposal is not updated when the protocol changes later. This applies to the proposal that set out how extensions mature. Peter Alexander authored it, it dates from 2026-09-25, it went through PR #3392, and it is classed as a Process proposal with Final status. Kept as a record of the accepted design, it is SEP-3392, "Extension Lifecycle".